**Catching GitHub access problems earlier in Claude Code**

Two GitHub problems surface sooner as of Claude Code 2.1.248. Pushes to very large repositories can be rejected when the GitHub CLI token is missing the `workflow` scope, so `/web-setup` now shows a warning about the missing scope. Separately, a GitHub account connected to a Claude account may have no access to the repository, which used to cause a failure once the cloud session had started. A pre-launch access check, with an explanation of the fix, is now part of `/ultrareview <PR#>`.